An older Claude Code installation uses Manual as its built-in default permission mode. The cutoff is v2.1.228 for macOS, Linux, and WSL, while native Windows needs the slightly later v2.1.233. Reaching the cutoff is the requirement for the built-in `auto` default. Until v2.1.283, that default is further limited to Pro, Max, Ultra, or Team plans in sessions that fetch feature flags.